Six new analysts start at a consulting firm on Monday, and the office's IT coordinator has a spreadsheet of their email addresses. He wants to bring each person into the firm's Claude organization from a script, then check afterwards who has been asked.

The Claude API beta reference covers both steps with one path and two methods. Create Invite invites a user to join the organization by email, and List Invites returns the organization's invites:

```
POST /v1/organizations/invites
GET  /v1/organizations/invites
```

The coordinator sends the `POST` for each of the six analysts. To review the result, he switches to `GET` on the same `/v1/organizations/invites` path, which lists the organization's invites so he can compare them against his spreadsheet.